**We've been running longer jobs on Claude Managed Agents, and I'd like to hand one off and walk away. Is there a way to be told when the agent has finished?**

Yes, Claude Managed Agents supports webhooks, as Anthropic noted in its May 6, 2026 announcement of the public beta of outcomes and multiagent orchestration. The pattern it describes has three steps: you define an outcome, you let the agent run, and you get notified when it is done. With the outcomes feature, you write a rubric for what success looks like. A separate grader checks the output against it and says what needs to change, and the agent takes another pass.